**What does a Claude Activity Feed response look like?**

*I'm writing a parser for `GET /v1/compliance/activities` in the Compliance API. Is the body a bare array of events?*

No, a successful response is a JSON object. Its `data` field holds an array of `Activity` records, alongside `has_more`, `first_id`, and `last_id`. Here is an example with one `claude_chat_created` record, whose `actor` object has the type `user_actor`:

```json
{
  "data": [
    {
      "id": "activity_01DeFgHjKmNpQrStUvWxYzAb",
      "created_at": "2026-04-10T08:09:10Z",
      "organization_id": "org_01Wv6QeBcDfGhJkLmNpQrSt8",
      "organization_uuid": "abcdef01-2345-6789-abcd-ef0123456789",
      "actor": {
        "type": "user_actor",
        "email_address": "user@example.com",
        "user_id": "user_01TuVwXyZaBcDeFgH2JkLmN4",
        "ip_address": "192.0.2.34",
        "user_agent": "Mozilla/5.0..."
      },
      "type": "claude_chat_created",
      "claude_chat_id": "claude_chat_01CdEfGhJkMnPqRsTuVwXyZa",
      "claude_project_id": "claude_proj_01KGp4eZNug9ri4kE35RSppq"
    }
  ],
  "has_more": true,
  "first_id": "activity_01DeFgHjKmNpQrStUvWxYzAb",
  "last_id": "activity_01DeFgHjKmNpQrStUvWxYzAb"
}
```

Note that `type` appears twice: once on the record and once inside `actor`. This is one example record of one activity type.